**`isLocalDevMcpEnabled` and moving local MCP servers**

`isLocalDevMcpEnabled`, when set to `false`, keeps local MCP servers out of both the export and the import in Claude Desktop on third-party (3P). When servers are exported, the app writes the names of their environment variables but none of the values. Until the user enters the values on the new device, an imported server might not work, or it might run without a limit that the user set in a variable.